**I revoked a Claude API key this morning and my teammate says its status should now read "revoked". Is that right? And what happens to scripts that still use it?**

The value to expect is `archived`, not "revoked". When you call the Claude API's Revoke API Key endpoint (a beta organization endpoint, `POST /v1/organizations/api_keys/{api_key_id}/revoke`), the key's `status` field becomes `archived`. Any script or service that keeps sending requests with that key will have them refused, and since revocation can't be undone, those scripts need a different key to keep working.

One exception matters: if your revoke call came back with a 5xx error, the key might still work, and you should send the revoke request again.